Ravi maintains a web app for remote music lessons on the Zoom Video SDK. The teacher's page sends custom messages, but the student's handler never runs. His code attaches the handler early:

```javascript
await client.init('en-US', 'Global', { patchJsMedia: true });
client.on('command-channel-message', handler);  // WILL NOT RECEIVE MESSAGES
await client.join(topic, jwt, userName);
```

The order is the fault. These messages travel on the command channel, and its subsystem is not active until a session has been joined. A `command-channel-message` listener registered between `client.init()` and `client.join()` receives nothing. The Zoom plugin's Web example, in Anthropic's knowledge-work-plugins repository, marks the setup order as critical: call `getCommandClient()` and register listeners after `client.join()`.

```javascript
await client.join(topic, jwt, userName);
const cmdClient = client.getCommandClient();
client.on('command-channel-status', (status) => { /* ... */ });
client.on('command-channel-message', (payload) => { /* ... */ });
```

Moving both steps below the join fixes Ravi's ordering problem.